**Walkthrough: Blocking a Refund Call in a PHP Tool Runner Agent**

An online shop runs a Claude agent on the PHP SDK's tool runner (beta), which executes tool functions and returns their results to Claude automatically. The owner wants a staff member to confirm each `issue_refund` call.

Start with the recommendation: human-in-the-loop approval is best built on a manual agentic loop. It is the exception to a broader rule, since the runner covers many other control needs by yielding the assistant message on each iteration before any tool runs. A team that stays on the runner has two techniques.

**Technique 1: gate inside the tool.** The tool's run function asks for approval first. If the staff member refuses, it returns a "user declined" result and never issues the refund. This works in every SDK that has the runner.

**Technique 2: take over from the loop.** A take-over denies the call from outside the function. Inspect the tool call in the yielded message, build a `tool_result` for every call in that message, and send both turns yourself:

```php
$runner->pushMessages(
    ['role' => 'assistant', 'content' => $message->content],
    ['role' => 'user', 'content' => $toolResults]
);
```

In PHP this stops the function only when `$toolResults` answers every call. Pushing the assistant turn alone lets the tools run. Limit the number of turns as well.

The second technique does not carry over to all languages. Python and C# still execute the function after a take-over, and Go has no take-over, so agents in those three must gate inside the function. The difference is possible because `pushMessages` and the runner's other hooks are SDK helpers and not Claude API parameters.